**Questions and answers: access and data protection in the Claude Enterprise plan**

*What did the plan include when Anthropic announced it?*
On September 10, 2024, Anthropic said the Claude Enterprise plan came with an expanded 500K context window, more usage capacity and a native GitHub integration for working on entire codebases with Claude. It also included enterprise-grade security features such as SSO (single sign-on), role-based permissions and admin tooling.

*How does an organization manage who signs in?*
The plan includes SSO together with domain capture. Anthropic describes this pairing as a way to securely manage user access and to centralize provisioning control.

*Can one person be put in charge of the workspace?*
Yes. The plan's role-based access comes with fine-grained permissioning, and an organization can designate a primary owner for its workspace. Anthropic says this enhances security and information management.

*Did any customer comment on protecting its own material?*
Taylor McCaslin, Product Lead for AI and ML Tech at GitLab, did so in Anthropic's announcement. McCaslin said Claude gives GitLab's team members a tool that feels like an extension of their work and expertise. By McCaslin's account, this lets the company take on more complex tasks and deliver greater impact "while ensuring GitLab's IP remains private and protected."